# Worked example: a code-review persona for Claude Code

A developer wants Claude Code to act as a reviewer in all of her projects. She writes an output style, a markdown file of saved instructions that alters Claude's role, tone, and output format, and saves it as `~/.claude/output-styles/code-reviewer.md`, a location that makes it available across projects:

```markdown
---
name: Code Reviewer
description: Thorough code review assistant
keep-coding-instructions: true
---

You are an expert code reviewer.

For every code submission:
1. Check for bugs and security issues
2. Evaluate performance
3. Suggest improvements
4. Rate code quality (1-10)
```

**Why keep the coding instructions?** Reviewing code is still software engineering work, and it benefits from Claude Code's security and code-quality guidance. Had she been replacing Claude's role entirely, she would have left them out. The flag has no effect in a session on the shorter system prompt; `CLAUDE_CODE_SIMPLE_SYSTEM_PROMPT` set to `0` selects the full prompt on any model.

**How does a style become active?** One route is a settings file: she can set `outputStyle` in `.claude/settings.local.json`.

**What changes in the Claude Agent SDK for TypeScript?** Two details matter. First, output styles are loaded when the options include `settingSources: ['user']` or `settingSources: ['project']` (in Python, `setting_sources=["user"]` or `setting_sources=["project"]`). Second, the TypeScript `Options` type has no top-level `outputStyle` field. The key belongs inside the inline `settings` object given to `query()`, shown here selecting the `Explanatory` style:

```typescript
const options = { settings: { outputStyle: "Explanatory" } };
```

Alternatively, `settings` can point at a settings file that sets `outputStyle`.